**One phrase, five meanings: event subscription in Zoom**

A developer who asks to fetch a Zoom meeting and "subscribe to events" has not yet said enough to pick an implementation. The Zoom plugin, a partner-built Claude plugin kept in the GitHub repository anthropics/knowledge-work-plugins, addresses this in a use-case guide within its general skill. The guide is titled "Retrieve Meeting Details and Subscribe to Events". It sets out the ways to retrieve meeting details and receive events, and it starts from the observation that the phrase has several meanings in Zoom, each calling for a different combination of skills.

The guide sorts these meanings into five patterns, numbered in this order: server-side webhooks over HTTP, server-side WebSockets, client-side SDK events, real-time media events, and polling the Reports API. All five use the `zoom-rest-api` skill. Four of them chain it into a second skill, written with an arrow, and the Reports API pattern alone does not.

The first and last patterns show the range. Pattern 1, server-side webhooks, has Zoom send events over HTTP to a backend. It uses `zoom-rest-api` → `webhooks` and is intended for account-level event monitoring and backend processing. Pattern 5 replaces delivered events with polling, meaning the application queries the Reports API itself. It needs `zoom-rest-api` only, and the guide assigns it to historical data and batch processing.